# Design note: what the user sees and what Claude sees when a Claude Code hook decides

`UserPromptSubmit` hooks (run on a submitted prompt) and `UserPromptExpansion` hooks (run when a typed command expands into a prompt) return similarly shaped JSON. Each field has a distinct audience.

For `UserPromptExpansion`, three fields matter:

- `decision` controls the flow. The value `"block"` keeps the command from expanding, and omitting the field allows it.
- `reason` is addressed to the user and appears when the command is blocked.
- `additionalContext` is addressed to Claude, as a string placed in context next to the expanded prompt.

The first two are top-level keys, and the third belongs under `hookSpecificOutput`:

```json
{
  "decision": "block",
  "reason": "This slash command is not available",
  "hookSpecificOutput": {
    "hookEventName": "UserPromptExpansion",
    "additionalContext": "Additional context for this expansion"
  }
}
```

A script can also block by exiting with code 2. Its stderr then takes the role of `reason` and is shown to the user in the block message.

`UserPromptSubmit` has a further control over that message. Unless told otherwise, Claude Code closes the block message with `Original prompt:` and the text that was submitted. Printing `"suppressOriginalPrompt": true` within `hookSpecificOutput` drops that text, for a `decision: "block"` response and for exit code 2 alike. A script that exits 2 would print:

```json
{
  "hookSpecificOutput": {
    "hookEventName": "UserPromptSubmit",
    "suppressOriginalPrompt": true
  }
}
```

The setting governs the message alone. Local files, including the session transcript and the prompt history, can still contain the prompt.